**Q: A friend told me the rate limit they get on the Claude API. Safe to size my worker pool around the same number?**

Don't rely on it, because the Claude API has no single rate limit that holds for everyone. Limits differ by tier and they differ by model, so your friend's figure matches yours only if the tier and the model are both the same and the figure is still current. Find the value for your own tier and the model you call at `https://platform.claude.com/docs/en/api/rate-limits.md`, where the current limits are published. Look it up again if you switch models or your tier changes, since either can change the limit that applies.